A private plugin repository has to have the Claude GitHub App installed on it, with the app connected to the submitter's Claude organization, before Anthropic's directory can read it through the developer portal (claude.ai/directory/manage). If that setup is missing, follow the portal's **Install the Claude GitHub App** link, complete the installation, and run validation once more. The portal flags this situation with **The Claude GitHub App can’t reach this repository**.